**Troubleshooting: the Synapse.org connector in Claude Code**

*Symptom: Synapse.org does not show up in Claude Code.*

The Synapse.org integration relies on Claude's ability to use remote connectors, and Claude Code gets it from a connection made in Claude. Work through these checks in order.

1. **Is it connected in Claude?** Connecting Synapse.org in Claude is the first step of the Claude Code setup. Complete it before changing anything in Claude Code.
2. **Do the accounts match?** Claude Code has to be signed in with the same Claude account that holds the connection. Run `/login` to switch accounts.
3. **Did you restart?** After signing in with the right account, restart Claude Code.
4. **Are you looking in the right place?** Run `/mcp` and read the claude.ai section of the list, which is where the connector appears.
5. **Is it hidden?** If the claude.ai section does not show it, select Show unused connectors at the end of that section.

*Symptom: the connector is listed, but some data cannot be retrieved.*

Check the access rules of the Synapse project in question. The connector provides search along with data and metadata retrieval, and data access is governed by the access controls that each project defines. Part of the data on Synapse is publicly available, while the rest needs approval from Synapse's governance team beforehand. For data in that second group, the step to take is getting that approval.